Section 8.3.6, Serious Adverse Event Reporting, of the FDA clinical protocol template in Anthropic's clinical-trial-protocol skill offers two alternative example texts that writers can customize: one for drug or biologic protocols and one for device protocols. In the drug or biologic example, serious adverse events (SAEs) are followed until satisfactory resolution, or until the site investigator deems the event chronic or the participant is stable. Supporting documentation requested by the Data Coordinating Center (DCC) or study sponsor should be provided as soon as possible.